The **Design systems** setting, under **Organization settings > Artifacts** on claude.ai, must be on before Claude Code's `/design-sync` command can create a first Design System artifact on a Team or Enterprise plan. It is off by default on Enterprise. Organizations that use custom roles also need the **Design systems** capability. An Owner is the person to ask for either one.